An organization may want all of its Claude Code users to have certain remote MCP (Model Context Protocol) servers in addition to the ones each person adds. It supplies them through the `managedMcpServers` key. That key is restricted to the managed settings the organization deploys, and user, project, and local settings files cannot be used for it.